One upload at a greenhouse-automation vendor has shown a spinner for two days. The page clears the spinner only when a notice arrives saying that the file check is over.

That notice is `claude_plugin_security_scan_completed` on the Compliance API Activity Feed, and it does not cover every ending. For Claude Enterprise plugins, the event is emitted when a content scan ends with `status: completed`, whatever its `assessment`. A scan that ends `errored` emits no event, so a listener could wait indefinitely.

Two changes follow. The page should stop depending on the feed alone and read the version's `content_scan` from the Plugins API with `GET /v1/organizations/plugins/{plugin_id}/versions/{version}`. It should also stop equating the event with approval, since a completed scan emits it regardless of how the content was assessed.